Working on a dog-grooming salon's booking app, a developer has written a Pydantic class for how a labeled review should look. His draft then builds a dummy object filled with empty strings and zeros, meant to show Claude a sample of the answer.

No sample object is needed. With structured outputs on Claude Platform, Claude's response follows a schema that travels with the request, and in the Python SDK the `BaseModel` subclass is what defines that shape. The class itself goes into the `output_format` argument of `client.messages.parse()`, by name and without parentheses:

```python
from pydantic import BaseModel

client = Anthropic()


class Classification(BaseModel):
    category: str
    confidence: float
    tags: list[str]
    sentiment: str


review = "Biscuit looks wonderful, though we waited ages."
response = client.messages.parse(
    model="claude-opus-5-6",
    max_tokens=1024,
    output_format=Classification,
    messages=[{"role": "user", "content": f"Classify this feedback: {review}"}],
)
print(response.parsed_output)
```

Here `output_format=Classification` tells `claude-opus-5-6` which four fields its answer contains.